**Q: I'm a solo practitioner setting up legal-builder-hub, and it's asking about restrictive versus permissive. What's the difference, and will it just pick for me?**

The choice sets `mode:` in `allowlist.yaml`, the file that gates skill installs in `legal-builder-hub` (anthropics/claude-for-legal). `restrictive` is the fail-closed template default: it refuses unknown sources until you add them. `permissive` flags unknown sources and asks you before installing. The `cold-start-interview` skill offers permissive to solo and small firms, reasoning that they lack IT-curated publisher lists, so restrictive mode would refuse everything. It keeps restrictive for midsize and large firms, in-house teams and government. It won't decide silently: Claude is told to always confirm the mode with you and never to write permissive without your explicit consent.